**Add an example, and ask Cowork to flag uncertainty**

These are two practices for getting a better draft from Claude Cowork, for instance a call themes brief. The first is to drop an example you like into the working folder, the folder Cowork is pointed at, so that Cowork matches its structure and voice. The second is to add "flag anything you're not confident about" to the prompt, which shows you where to look first during review.